**The primary model decides whether system context can be appended**

When working out whether a Managed Agents session can accept added system-level context for this turn and later ones, look at the agent's primary model and nothing else. Claude Managed Agents, currently in beta, tests only that model against its supported list. Claude Sonnet 5.5 or Claude Haiku 5.5 in the primary role is on the list, whereas Claude Sonnet 5 is absent from it. This rule governs events sent with `type: "system.message"`.